**An alphabetical list without sorting it yourself**

Gareth built a support screen in Ruby that downloads his platform's whole list of user profiles and then sorts it alphabetically in memory, so that staff can scan for a name.

Version 1.68.0 (2026-09-01) of the Anthropic Ruby SDK added sorting of the user profile list by name. Gareth can upgrade, request the list with `order_by=name`, and remove his own sort step. The same release put a new field, `external_user_onboarded_at`, on user profiles, which he can show as another column.

Two organization-level additions shipped in 1.68.0 as well, and they concern whoever writes his company's admin tooling. The SDK gained support for organization compliance settings in the Admin API, and it began supporting pagination on the organization rate limit list endpoints.